**Collector on port 4317 receives nothing**

Priya pointed Claude Code v2.1.323 at her local gRPC collector, `http://localhost:4317`, started a session and found the backend empty. She had set the address but never said which protocol to speak.

On Claude Code v2.1.323 or later, `OTEL_EXPORTER_OTLP_PROTOCOL` defaults to `http/protobuf` whenever the OpenTelemetry endpoint is a valid `http://` or `https://` URL. Her address starts with `http://`, so the OTLP exporter used `http/protobuf` against a collector expecting gRPC. A gRPC endpoint needs the protocol named explicitly:

```bash
export CLAUDE_CODE_ENABLE_TELEMETRY=1
export OTEL_METRICS_EXPORTER=otlp
export OTEL_EXPORTER_OTLP_ENDPOINT=http://localhost:4317
export OTEL_EXPORTER_OTLP_PROTOCOL=grpc
claude
```

If data still fails to arrive, Priya can run `claude --debug-file <path>` and read the log at that path, where failures from her own exporters appear as `[3P telemetry]` errors.